A single failed item stops delivery of an initiation report until it is fixed. The eight items are: DOCX report and XLS model both created; 30-50 pages; 25-35 real PNG/JPG chart files embedded; 12-20 tables; 10,000-15,000 words; 3-5 hyperlinks tested and working; 10 numbers cross-checked and matching between the two files; and the "INITIATING COVERAGE" header on page 1. This quick final review is the Pre-Delivery Final Check in the quality checklist of the initiating-coverage skill, in the equity-research plugin of anthropics/financial-services.